**Restart errors in Claude Managed Agents sessions with async tools**

Claude Managed Agents is in beta (header `managed-agents-2026-04-01`). In a session with async tools, the agent starts scripts, and the scripts make the tool calls. A turn can stop while scripts are still open, and most stops leave them open.

Several stops are `exhausted` errors, meaning `session.error` events whose `retry_status` has the type `exhausted`. One kind deserves separate study: an `exhausted` error that comes from outside a model request and is neither one of the separately named stops, such as the tool use limit, nor an error that ends scripts outright. On the primary thread, this is the only kind of stop at which your next message ends scripts.

The same kind of stop can arrive while the server is starting to run a thread again. This applies to any thread, and the moment can be directly after you send an answer or a message. The thread then goes idle in one of two ways.

In the first case, the thread was at `requires_action` and some call still waits on you. The new idle event reports `requires_action` once more, and the scripts remain open. Whatever you sent, answer or message, isn't read until the thread receives its next input.

In the second case, you had just answered the last waiting call, or the server had resumed its work on a `running` thread. The idle event reports `retries_exhausted` although scripts are open. The next time the thread runs, the server ends every one of them, including scripts that wait on you.